Turning tracing on in a user's or a project's Claude Code settings, or in managed settings, does not by itself produce OpenTelemetry traces from tasks and Code sessions in Claude Desktop on 3P (third-party deployments) that has `otlpEndpoint` set. Under that condition a single boolean key makes the decision, and traces remain off for as long as it is `false` or missing. The key to set to `true` is `otlpTracesEnabled`, which arrived in version 1.22209.0.